**Queues, Recordings and Regions in the Zoom Contact Center API reference**

The Contact Center API reference in the partner-built Zoom plugin (GitHub repository anthropics/knowledge-work-plugins) is an endpoint inventory generated from Zoom's official API Hub OpenAPI document. It groups operations by tag. The Queues tag holds 35 operations, the Recordings tag holds 4, and the Regions tag holds 7. Every path in these three groups begins with `/contact_center/` and is appended to the base URL `https://api.zoom.us/v2`, so listing queues means calling:

```
GET https://api.zoom.us/v2/contact_center/queues
```